# Worked Example: A Test Platform Measured Against MCP Tasks

This example follows a case from SEP-1686, the Model Context Protocol (MCP) Tasks proposal created on 2025-10-20. The proposal is a historical record of the experimental tasks feature in the `2025-11-25` specification; the draft specification moves tasks into the `io.modelcontextprotocol/tasks` extension (SEP-2663). Tasks wrap a request so that its status can be polled and its result retrieved later.

**The system.** Amazon's internal test infrastructure ran suites with thousands of cases, integration tests across services and performance benchmarks, and an MCP server wrapped it.

**Step 1: locate the limit.** The server offered a tool that read a range of log lines, but it had no workaround for executing test runs. Running a suite while streaming its logs would have taken a single hours-long tool call, and either the client or the server would have timed out. Agents could therefore start on failures only after the complete suite had finished.

**Step 2: see what already exists.** SEP-1686 observed that CI/CD platforms, like AWS Step Functions and Workflows for Google Cloud, already maintain execution state, logs and results. Its aim was for a thin MCP wrapper to expose such APIs, with polling kept out of the hands of a fallible agent.

**Step 3: check the operational effect.** Monitoring, alerting and observability tools would carry on unchanged under this design, since nearly all execution remains in the existing workflow-management system.

**Step 4: compare with the ideal.** The ideal for this platform was polling driven by the host application for intermediate results, so that a client could be notified when a long-running tool completed.

**Result.** Coverage was partial. SEP-1686 enabled polling but did not fully support this use case, and it treated an extension of the Task execution model as future work.